A private IP range such as `10.0.0.0/8` is an unreliable place for an OpenTelemetry collector that serves Claude for M365, the Claude add-ins for Excel, PowerPoint, Word, and Outlook. The add-in is served from the public internet, and browsers can refuse its requests to a host whose address is private. The collector may then receive nothing, and the task pane displays no message about it. Administrators should open the browser's developer tools and confirm that exports arrive.